**Turning on forked subagents in Claude Code**

Priya maintains a logistics API. A colleague told her that Claude Code can fork off helper agents, but she found no sign of this in her own installation and assumed it was out of reach.

The feature she wanted is forked subagents. A subagent is a helper agent that Claude Code runs alongside the main conversation. Claude Code 2.1.117, released April 22, 2026, made it possible to enable the forked kind on external builds through an environment variable, `CLAUDE_CODE_FORK_SUBAGENT`, set to `1`.

Priya first confirms which version she has installed, then sets the variable before starting Claude Code:

```bash
claude --version
export CLAUDE_CODE_FORK_SUBAGENT=1
claude
```

The 2.1.117 change was an opt-in: on external builds, setting the variable was the way to enable forked subagents.